Claude Platform on AWS serves Delete a Telemetry Destination from a regional host, `aws-external-anthropic.$AWS_REGION.api.aws`. The curl request is signed with AWS SigV4 using an access key ID and secret access key. It also sends a session token in `x-amz-security-token` and a workspace ID in `anthropic-workspace-id`. The deletion can't be undone.

```bash
curl https://aws-external-anthropic.$AWS_REGION.api.aws/v1/organizations/telemetry_destinations/$DESTINATION_ID \
    -X DELETE \
    -H 'anthropic-version: 2026-10-21' \
    --aws-sigv4 "aws:amz:$AWS_REGION:aws-external-anthropic" \
    --user "$AWS_ACCESS_KEY_ID:$AWS_SECRET_ACCESS_KEY" \
    -H "x-amz-security-token: $AWS_SESSION_TOKEN" \
    -H "anthropic-workspace-id: $ANTHROPIC_AWS_WORKSPACE_ID"
```